Where a file shows up in a transcript depends on where the eval runner recorded it. In the full report viewer of the claude-api skill's hill-climbing workflow, material given to the Claude app as input appears ahead of the opening user message, while material the app generated appears under the turn responsible for it. The runner gets the first placement by listing the file on the case's `results.jsonl` row and the second by listing it on the producing trace turn. The key is named `attachments` in both spots.